`Not found`, with nothing else in the message, is a Claude Compliance API 404 that has two possible meanings: the request did not authenticate, or the path does not exist. Any endpoint can send it, and list endpoints such as `GET /v1/compliance/activities` are included. The Security posture endpoint, `GET /v1/compliance/organizations/{organization_id}/security_posture`, is an exception. There, a bare `Not found` has other causes and does not mean that authentication failed.